To read the output token count of a streamed Claude API response in PHP, build the finished message first. Feed every event into an accumulator, then ask it for the message and read `usage->outputTokens`. In the Claude PHP SDK (v0.5.0+ for the named parameters here), that accumulator comes from `MessageAccumulator::forMessages()`.

```php
use Anthropic\Lib\Streaming\MessageAccumulator;

$stream = $client->messages->createStream(
    model: 'claude-opus-5-6',
    maxTokens: 64000,
    messages: [['role' => 'user', 'content' => 'Write a haiku']],
);

$accumulator = MessageAccumulator::forMessages();
foreach ($stream as $event) {
    $accumulator->accumulate($event);
}
if (!$accumulator->isComplete()) {
    throw new RuntimeException('The stream ended early');
}
$message = $accumulator->message();
echo $message->usage->outputTokens, "\n";
```